At a property management office, tenants text about repairs, and the office has promised to respond within a set time. Texts get answered, but nobody creates the follow-up job or tracks whether the promise was kept. Dana, the operations coordinator, asks a contractor to automate that step.

The SMS follow-up automation scenario, one of the Zoom Phone patterns in the partner-built Zoom plugin for Claude, addresses it. It combines `zoomphonesms://` with the SMS events from Zoom Phone Smart Embed, and uses them to trigger follow-up tasks and SLA timers. An SLA (service-level agreement) timer counts down the response time the office has committed to. In Dana's case, messaging activity would be what creates the repair task and starts the clock. The plugin is published in Anthropic's knowledge-work-plugins GitHub repository.